**Q: Oldest Opus that handles programmatic tool calling?**

Claude Opus 4.5 (`claude-opus-4-5-20251101`) is the lowest Opus version listed. The complete Opus set is seven models: Claude Opus 5.6, 5.5, 5, 4.8, 4.7, 4.6, and 4.5. Each one supports the feature, which has Claude call your tools from code inside a code execution container, through the Messages API on the Claude API, Claude Platform on AWS, Claude Models on Google Cloud (Anthropic managed), and Microsoft Foundry (hosted on Anthropic). Whichever Opus you pick, the request needs the code execution tool with version `code_execution_20260120` or later.